**Q: For a new chemical entity meant for long-term use, I remember the clinical-trial-protocol skill citing two Phase 3 trials and around 1,500 patients. Do I have that right?**

Yes, those are its figures. In its NDA (New Drug Application) research track, the skill from Anthropic's anthropics/healthcare repository says a new chemical entity typically needs two adequate and well-controlled Phase 3 pivotal trials. It puts the safety database at typically 1,500 or more patients, a number tied to chronic use. Both figures carry the word "typically", and Claude is told to extract the pivotal trial count and safety database size from approved trials it finds through Drugs@FDA and ClinicalTrials.gov.